**State handles in sessionless MCP: what makes a good one**

SEP-2567, "Sessionless MCP via Explicit State Handles" (created 2026-03-11, status Final), removes sessions from the Model Context Protocol. A server that needs state across tool calls returns an identifier, called a state handle, from a creation tool and accepts it as an argument on later calls. The SEP's guidance for servers on these handles is non-normative. A handle is a tool-design pattern and not a protocol feature, so a server may shape it however suits its domain.

The first recommendation concerns the handle's form. Compare `cart_user42_2026-03-11` with `bsk_a1b2c3`. The first exposes internal structure, which invites clients to parse it and models to guess it. The second is opaque and invites neither, and it is the kind the SEP recommends.

The second recommendation concerns who may use a handle, and it depends on whether the server authenticates its callers. On an authenticated server, holding a handle is not authorization. Handles end up in chat logs, copy-paste buffers and subagent prompts, so the server should validate the pair `(handle, auth_context)` on every call, checking the handle together with the authorization on the request.

An unauthenticated server has no auth context to check, and there the handle is necessarily a bearer token: whoever holds it can use it. For that case the SEP recommends generating the handle with at least 128 bits of cryptographically secure entropy and bounding its lifetime.

As a Final SEP, SEP-2567 is a historical record of the design as accepted. The current MCP specification and its changelog carry the authoritative requirements.